The "Communicating clearly" text, a system prompt addition asking Claude Fable 5.2 for plain, self-contained messages to a low-context reader, had observable effects in Anthropic's testing. On agentic tasks, final reports became less dense and contained fewer semicolons. On workflow automation tasks, sentences also became shorter. Developers should adapt the text to their readers and product, and they can add instructions about length or request specific details.